Amara, chief of staff at a fund, is writing an internal inventory of what each Claude plugin exposes. She has recorded the AngelList plugin's matched get and list pairs, such as `get_close` and `list_closes`, along with its two document tools, `get_document` and `download_document`. What is left over?

Six more names appear in the tool list of the AngelList plugin for Claude. Four are get tools:

- `get_me`
- `get_rolling_fund`
- `get_subscription`
- `get_vehicle`

Two are list tools:

- `list_assets`
- `list_partners`

AngelList's listing in the Claude marketplace shows these tools by name only, without descriptions or parameters. Amara copies the six names into her inventory exactly as written, in a group separate from the pairs and the document tools.